# Design note: telemetry, updates and the banner in a Claude Desktop rollout

**Scope.** This note records the Claude Desktop managed configuration keys that an IT team uses to export telemetry to its own collector, control updates and show an organization banner. The names are MDM keys, the form used for plist or registry deployment.

**Export.** Three OpenTelemetry keys were part of the baseline configuration listed under v1.3036.0 (2026-04-16). The string `otlpEndpoint` named the collector endpoint, the enum `otlpProtocol` selected the exporter protocol, and the object `otlpHeaders` carried the exporter headers. Resource attributes came later, when v1.5354.0 (2026-04-29) added the object `otlpResourceAttributes`. Its JSON form, for local-file or bootstrap remote configuration, was:

```json
{
  "otlp": {
    "resourceAttributes": "<object>"
  }
}
```

**Blocking switches.** The baseline separated three booleans with similar names. `disableEssentialTelemetry` blocked essential telemetry, `disableNonessentialTelemetry` blocked nonessential telemetry, and `disableNonessentialServices` blocked nonessential services. The rollout plan records a decision for each one.

**Updates.** Two baseline keys governed updating. The boolean `disableAutoUpdates` blocked auto-updates, and the integer `autoUpdaterEnforcementHours` set the auto-update enforcement window. The team tracks its installed version next to these keys, because several keys in the plan first shipped after the baseline.

**Banner.** The newest key in this note is `banner`, an object for the organization banner, which v1.7196.0 (2026-05-12) introduced. It takes an object, unlike the boolean switches above.